Cookies can pin a Model Context Protocol (MCP) client to one server instance, so that its reply to a request for user input (an elicitation) goes where the tool call started. Clients must pass the cookies along, load balancers need special configuration, load becomes uneven and costlier, and the tool remains responsible for pairing the elicitation with its call. SEP-2322, a Final proposal created 2026-02-03, calls this approach statefulness in load balancing and notes that it often costs less than shared persistent storage.